**Memo: tracking what our agent sessions consume**

To: platform team
Re: Claude Managed Agents (beta) on Amazon Bedrock

AWS operates and bills this service, so questions about charges go to AWS's guide to Claude Managed Agents. Three points shape how we track consumption.

**We can't set a session budget.** Session budgets aren't offered on Amazon Bedrock. Our application has to follow each session's `usage` field itself (`Usage` for the C# and Go services). This includes recurring jobs. Scheduled deployments aren't offered either, so those sessions are started by Amazon EventBridge Scheduler, and our tracking should pick them up along with the sessions that users start.

**The `auto` policy can add model requests.** A permission policy determines whether a tool call needs approval. Under `auto`, Claude Managed Agents can send extra model requests to evaluate a call. The Charges section of AWS's guide explains how AWS charges for those requests, and whoever builds the forecast should read it before estimating tool-heavy agents.

**We need to know which toolsets use `auto`.** Our request bodies don't settle that, because a toolset that sets no policy in `default_config` receives a default. The saved value is in the response: after each create or update, look at `default_config.permission_policy` on every toolset. Java and PHP call this path `defaultConfig.permissionPolicy`, and C# and Go call it `DefaultConfig.PermissionPolicy`. Agents that colleagues build in the Amazon Bedrock console need the same check, since the console applies values of its own.

Proposed work: log each toolset's saved policy when an agent is created or updated, record `usage` for every session, and add console-created agents to the inventory.